Tenants report leaks through an apartment maintenance bot. One service sends the opening request to Claude, and a separate queue worker sends back work-order lookups using its own shorter tool list. Jobs in which Claude also wanted an appliance manual fail with a 400 whose message ends:

```text
but no `web_fetch` tool was provided
```

The Claude API had deferred that fetch. When Claude calls a server tool, which Anthropic runs, in parallel with a client tool, which the developer's code runs, the API returns first with `stop_reason: "tool_use"` and runs the server tool once the `tool_result` blocks arrive. The worker's resume request no longer defines `web_fetch`, the tool that is still waiting, so it fails.

The repair is to resend the same `tools` array as the original request, for example by storing it with the queued job.